At a publishing group, the messaging security lead notices that staff paste sensitive material into Claude Enterprise chats and upload files there, outside the controls that protect the company's other systems. He wants matching protection and a retained record.

Proofpoint's Claude Compliance API integration covers both halves. Sensitive data in prompts, responses, and files is protected with DLP (data loss prevention), AI-aware classifiers, and Insider Threat signals. Activity is also captured and retained for eDiscovery, supervision, and compliance purposes, consistent with the controls on the rest of the tech stack.

The Compliance API gives security platforms access to Claude activity. Only the Primary Owner can switch it on for Claude Enterprise, from Organization settings > API. He then needs an access key and the Proofpoint setup guide. Conversation content comes from Claude Enterprise; the API does not provide prompts or model responses for Claude Platform.